**`items()`, `hasNextPage()` and `nextPage()` in the Anthropic Java SDK**

These three methods on a page object such as `BatchListPage` support manual pagination in the Anthropic Java SDK. `items()` gives the current page's entries, `hasNextPage()` reports whether another page exists, and `nextPage()` fetches it from the Claude API:

```java
BatchListPage page = client.messages().batches().list();
while (true) {
    for (MessageBatch batch : page.items()) {
        System.out.println(batch);
    }

    if (!page.hasNextPage()) {
        break;
    }

    page = page.nextPage();
}
```

The loop ends when `hasNextPage()` returns false.